**`make deploy-infra`**

`make deploy-infra` is the command that the onboarding guide of the archived anthropics/riv2025-long-horizon-coding-agent-demo repository says to always use for deploying infrastructure.

```bash
make deploy-infra
```

It automatically passes the correct values for two CDK context variables (deploy-time settings): `vpcId`, which selects an existing VPC, and `agentCoreRoleName`, which must be `claude-code-agentcore-role`. According to the guide, running `cdk deploy` directly without context variables will create a new VPC and attach policies to the wrong role.